**Odd one: the last status line in a Claude response said that the response had been cut off. I thought these notes only ever came before a tool call?**

That can happen. A progress update, the short note Claude writes for the person watching an agent, ordinarily sits right before the tool call it introduces. When a response is interrupted, though, the final item can be a progress update reporting that the response was cut off.

This applies on the Messages API, where the beta setting `thinking.display: "updates"` (with `thinking-display-updates-2026-08-18`) makes the notes readable. Your loop shouldn't assume that a `tool_use` block always follows an update. Write the handler so that a response ending on one of these thinking blocks is an expected case.